Scanning repositories as their code changes is the behavior Anthropic attributes to the newest release of its Claude Security product. At the time of the Claude changelog entry dated November 23, 2026, that release carried public beta status. The same entry, "Earlier Claude Security version retires," calls it the latest version of Claude Security and names it as the destination for most Claude Enterprise projects.